**What value belongs in `after_id` when paging one chat's messages?**

*My plan for the Compliance API was to take the last `claude_chat_msg_...` ID on a page and send it as `after_id`. Sound right?*

Use the cursor fields from the response instead. Get chat messages, available to Claude Enterprise organizations, accepts `limit`, `after_id` and `before_id` for paging through very long chats, and its response closes with `has_more`, `first_id` and `last_id`. In Anthropic's sample response those cursors are encoded strings, not message IDs:

```json
{
  "has_more": false,
  "first_id": "eyJtc2dfdXVpZCI6ICIwZjcwYjA2Ni0uLi4ifQ==",
  "last_id": "eyJtc2dfdXVpZCI6ICJhNGUwYjE3Mi0uLi4ifQ=="
}
```

Set `limit`, read `has_more`, and build the next request from the returned cursor. Paging is optional here, because a request without `limit` returns every message in the chat at once.